**Q: A teammate wrote `"matcher": "Edit, Write"` in our Claude Code hooks config. I'm fairly sure only the pipe character works there, so is that hook broken?**

The hook is fine. In a Claude Code hook matcher, which is the field that limits when a hook fires, a comma separates alternatives just as a pipe does. These two lines are equivalent:

```json
"matcher": "Edit|Write"
```

```json
"matcher": "Edit, Write"
```

On a `PostToolUse` hook, either form fires when Claude uses the `Edit` tool or the `Write` tool, and neither fires for `Bash`, `Read` or any other tool. You can leave your teammate's version as it is, or switch to the pipe if you want the file to use one style.